Yard supervisors at a lumber distributor don't want to keep reconnecting to the stock-count MCP server in Claude Enterprise. The developer, who is collecting values for a connector over an MCP tunnel, has drafted a comma-separated scope list and considered a reminder email about signing in again.

The fix belongs in **Requested scopes**, a field of the connector setting **Tunnel OAuth configuration**. It holds the scopes that Claude requests at sign-in, separated by spaces. If the authorization server's metadata lists `offline_access`, including it keeps members connected:

```
openid docs:read docs:write offline_access
```

With dynamic client registration, each scope in the field, `offline_access` included, has to be among those that Claude registers. Otherwise, the distributor uses its own OAuth client. Because the values are fixed after the Owner adds the connector, the developer checks the metadata before handing the list over.